The Litigation Counsel Plugin (`litigation-legal`) in Anthropic's anthropics/claude-for-legal repository is meant for three roles. In-house litigation counsel use all of it: intake, triage, status, history and briefings. Associate GCs and Deputy GCs, where GC means general counsel, use it primarily for portfolio oversight and board reporting rollups. The GC uses it for quick status on the portfolio and for a deep dive on any one matter.